**Q: I assume the Early Reachability Audit in the Claude Security plugin is where the attack-surface-analysis skill goes hunting for vulnerabilities. Is that right?**

No. The Early Reachability Audit describes itself as "Not a bug-hunting stage". Individual vulnerabilities that turn up along the way are a byproduct, not the goal. Its purpose is to map which sensitive or complex code paths are reachable before authentication, without victim interaction, or before the protocol state transition that should gate them, and to rank those paths for audit attention.

The stage also gives Claude a firm network rule: "Never reach out to the internet for any reason." That rule excludes even documentation fetches, such as downloading a protocol's written definition.